`server.mcp_config.env` is the place in an MCPB manifest where user config is wired to environment variables, and the wiring is explicit. MCPB, the format that bundles a local stdio MCP server with its runtime, adds no automatic prefix and has no `MCPB_CONFIG_*` convention. The names the server reads are exactly the ones declared. With this declaration:

```json
"env": {
  "ROOT_DIR": "${user_config.rootDir}"
}
```

the server reads `process.env.ROOT_DIR` to get the value that the user entered for `rootDir` at install time.